Prompt checks, the part of Inference hooks in which a Claude Enterprise organization's AI security server allows or denies a prompt before inference, can't see image-only content. The request they rely on, the prompt frame, can hold two things about an attachment: metadata and extracted text. Raw image bytes and raw file bytes are absent. A screenshot of a document therefore passes a prompt check uninspected. Ordinary documents may be partial as well, as the transcript might include only what Claude reads as text.